**Trying to imitate async tools from within the SDK runner**

One tempting workaround for a slow job is to have the tool report that it hasn't finished yet, so Claude can move on. The beta tool runner in Anthropic's SDKs gives tool functions no means of sending back such an in-progress result, and Claude waits on every tool it calls. Letting Claude proceed during a slow tool is what the Messages API's async tools feature is for, and using it means building the tool-use loop by hand.